The terminal-login application, registered in your identity provider so that developers can log in from a terminal, also serves the web console of a self-hosted Claude Managed Agents server. The console signs people in through it. Each token is checked against the first entry of `audiences` in the issuer entry, which is why this application's audience has to be listed ahead of any others.